**`agent.message` and `session.thread_status_idle` in a thread stream loop (Python)**

`agent.message` and `session.thread_status_idle` are the two event types a simple Python loop needs when following one Claude Managed Agents (beta) subagent. An `agent.message` event carries `content`, a set of blocks, and the loop prints `block.text` from blocks whose `type` is `"text"`. A `session.thread_status_idle` event means the agent awaits input, so the loop breaks.

```python
with client.beta.sessions.threads.events.stream(
    thread.id,
    session_id=session.id,
) as stream:
    for event in stream:
        match event.type:
            case "agent.message":
                for block in event.content:
                    if block.type == "text":
                        print(block.text, end="")
            case "session.thread_status_idle":
                break
```